**Q: I assumed a broken `allowedHttpHookUrls` in managed settings shuts off every HTTP hook in Claude Code. One of ours still fired. Why?**

The key merges across settings files. On Claude Code v2.1.267 or later, an invalid managed `allowedHttpHookUrls` becomes an empty managed allowlist until you fix it, but a hook still runs if a user, project, or local settings file lists its URL. `httpHookAllowedEnvVars` works the same way: with the managed list empty, a header variable is interpolated only if another settings file names it.

When just one entry in either key is invalid, v2.1.267 or later strips it and enforces the rest. Check the version too, because earlier releases drop the whole key when its value or any entry is invalid.